**`$ANTHROPIC_IDENTITY_TOKEN_FILE` in a manual federation check**

`$ANTHROPIC_IDENTITY_TOKEN_FILE` holds the path of the projected service-account token in an EKS pod configured for Claude API Workload Identity Federation. A manual check run inside the pod reads that file into `JWT` and sends the contents as the `assertion` of a JSON request to the token endpoint. The four ID fields are filled from the pod's other environment variables.

```bash
JWT=$(cat "$ANTHROPIC_IDENTITY_TOKEN_FILE")

curl -sS https://api.anthropic.com/v1/oauth/token \
  -H "content-type: application/json" \
  -d @- <<JSON
{
  "grant_type": "urn:ietf:params:oauth:grant-type:jwt-bearer",
  "assertion": "$JWT",
  "federation_rule_id": "$ANTHROPIC_FEDERATION_RULE_ID",
  "organization_id": "$ANTHROPIC_ORGANIZATION_ID",
  "service_account_id": "$ANTHROPIC_SERVICE_ACCOUNT_ID",
  "workspace_id": "$ANTHROPIC_WORKSPACE_ID"
}
JSON
```